**Q: I'm building an agent on Claude and hitting two walls: it forgets everything it figured out once a conversation ends, and on long jobs it runs out of room. Is there a worked example that handles both?**

The Claude Cookbook notebook "Memory & context management with Claude Sonnet 4.6," published May 22, 2025, targets this pair of problems, and it pairs each one with its own feature. For patterns lost between conversations, it uses Claude's memory tool (`memory_20250818`), which lets Claude write down what it learns for future reference. For context windows that fill up during extended interactions, it uses context editing, which manages the context automatically, for example by clearing old tool results. The notebook's main demo is a code review assistant in Python that uses both features.